What a Slack workspace stores for Claude Tag and what applies in it after the organization's Slack defaults are counted are separate questions. Reading `anthropic_beta_claude_tag_slack_workspace` in the Anthropic Terraform provider answers the first by default: `settings` shows stored values only. To get the values in effect, with each member of `sources` naming the originating level, turn on `include_inherited`.

```hcl
data "anthropic_beta_claude_tag_slack_workspace" "stored" {
  id = var.workspace_id
}

data "anthropic_beta_claude_tag_slack_workspace" "in_effect" {
  id                = var.workspace_id
  include_inherited = true
}
```